A platform engineer had approved her team's Claude Code tool servers by name for months. She added one more approval, this time by its launch command, and colleagues reported that locally started servers already on the list were now blocked.

The behavior follows a matching rule in `allowedMcpServers`, the allowlist of MCP servers users can add. Once the list contains any `serverCommand` entry, a stdio server, one started by a command, must match a `serverCommand` entry. Her list looked like this:

```json
{
  "allowedMcpServers": [
    { "serverName": "build-helper" },
    { "serverCommand": ["npx", "-y", "@modelcontextprotocol/server-filesystem"] }
  ]
}
```

Because `build-helper` is a stdio server, its name entry no longer admits it. She adds a `serverCommand` entry with that server's exact command and arguments. The parallel rule covers remote servers: once the list contains any `serverUrl` entry, a remote server must match a `serverUrl` entry.